**Q: Our department just got Claude enabled through our cloud provider. My guess is that access alone doesn't make us ready for a rollout. Does Anthropic see it that way?**

It does, judging by the agenda of Anthropic's webinar "Best Practices for Government: Expanding Claude Across Your Department", scheduled for January 20, 2027. The first agenda item is headed "What you need beyond model access", and it lists four things that a department rolling out Claude has to set up: a gateway, cost tracking, managed settings and device rollout. The webinar promised to explain how to set up each of those as part of a path from first test to managed rollout of Claude Code and Claude Desktop.